Claude Opus 5, working as executor with a pre-release snapshot of Claude Fable 5.1 as the advisor it consulted, was the most accurate configuration Anthropic had measured on its internal agentic-coding benchmark as of August 2026. The pairing cost $6.21 USD per attempt. Consultations accounted for $2.47 USD of that. The executor spent $1.26 USD less per attempt than Claude Opus 5 alone at its default effort, a saving that covered about half the cost of the advice.